Storage actions alone don't complete a hand-written IAM policy for setting up Enterprise Frontier Safeguards, a beta on Claude Platform on AWS. Changing the Compliance API setting requires `UpdateComplianceSettings`. Reading your organization's policy for new workspaces requires `GetAccountWorkspacePolicy`, while modifying it requires `UpdateAccountWorkspacePolicy`. To view what Anthropic has approved for the organization, add `GetAccountPrograms`. All four belong to `aws-external-anthropic` and are allowed on `Resource: "*"`.